**Q: After enabling TLS termination in srt, a service that needs my client certificate stopped working, and another client rejects the proxy's cert. What do I do?**

Add those hosts to `network.tlsTerminate.excludeDomains`, which uses the same pattern syntax as `allowedDomains`:

```json
"tlsTerminate": {
  "excludeDomains": ["internal-mtls.example.net"]
}
```

Anthropic Sandbox Runtime (srt) tunnels matching CONNECTs opaquely, so the client inside the sandbox completes its own handshake with the real upstream. The option exists for the two cases termination fundamentally breaks: mTLS upstreams, where only the in-sandbox client holds the client certificate, and certificate-pinning clients that reject the MITM certificate. Excluded hosts remain subject to the domain allowlist, but `filterRequest` and credential injection do not apply to their HTTPS traffic.